A finance clerk believes a patent fee was paid last month and finds it odd to be questioned before changing one word in a tracking file. The question comes from the portfolio skill in the ip-legal plugin of Anthropic's claude-for-legal repository. For non-lawyer users, `/ip-legal:portfolio --update` gates recording four kinds of action as "filed": a §8 declaration (the US trademark Declaration of Use), a §9 renewal, a patent maintenance fee payment, and an international annuity.

The skill gives its reason directly: "If the record is wrong — missed due date, wrong entity size, wrong specimen of use — the deadline doesn't move, and the asset can still lapse." Entity size (large, small or micro) drives USPTO fees. So the clerk confirms with the attorney or foreign associate who filed, or with the registry, before answering yes.